Wanjiru manages networks for a university research group that calls the Claude API from two labs and a computing cluster. Some machines use the older address format, some use the newer one, and the cluster occupies a whole block of addresses. Before restricting where the group's keys work, she needs to know whether all of that will fit.

The IP allowlist in the Claude Console, which refuses requests to covered services from addresses not on the list, accepts three kinds of entry: IPv4 addresses, IPv6 addresses and CIDR ranges. A CIDR range describes a block of addresses in one entry, so she can add the cluster's block without typing each machine.

The limit is 1,000 per organization, so it is shared by both labs and the cluster if they belong to one organization. Anthropic announced the feature in beta on November 5, 2026.